**I want the untrusted file gone from the opening message, even mid-conversation**

*Leaving an outsider-editable `CLAUDE.md` sitting there as an instruction bothers me more than losing earlier reasoning. What's the clean way on the Claude API?*

Move the text out of the opening message or `system` into the `tool_result` form, and delete every earlier `thinking` and `redacted_thinking` block. The move invalidates all of that thinking, which is why the blocks must go.

Three conditions apply:

- Do it once.
- Do it between tool rounds.
- Record the strip with the session, so later requests leave the same blocks out. An unrecorded strip resends refused blocks on the next turn and fails again.

The alternative is to leave the old text as sent and append new versions as `tool_use` / `tool_result` pairs, which keeps recent thinking.